A developer who wants a Zoom Room's device list calls `listZRDevices`, and one who wants to move the room to a different location calls `changeZRLocation`. Sensor data comes from `getZRSensorData`, and the URL of the virtual controller comes from `getWebzrcUrl`. The partner-built Zoom plugin in anthropics/knowledge-work-plugins records these Zoom Rooms API operations as subpaths of a room's own path, `/rooms/{roomId}`, on the base URL `https://api.zoom.us/v2`.

```
GET https://api.zoom.us/v2/rooms/{roomId}/devices
PUT https://api.zoom.us/v2/rooms/{roomId}/location
GET https://api.zoom.us/v2/rooms/{roomId}/sensor_data
GET https://api.zoom.us/v2/rooms/{roomId}/virtual_controller
```